**Content of the quiet-agent system message**

The turn-scoped system message in Anthropic's Python quiet-agent example, a beta Claude API instruction that lasts until the next user message, contains a single sentence. It tells Claude that the user has been without news for some time, requests a status of a few words, and directs Claude to carry on working.

```python
REMINDER = (
    "The user hasn't heard from you in a while: "
    "say in a few words what you're doing, then continue."
)
```